**Ready for review and All pull request events**

**Ready for review** and **All pull request events** are the two event choices that make a GitHub trigger on a Claude Code cloud scheduled task start a session when a draft pull request is marked ready. They matter because, by default, opening a draft PR or updating one doesn't start a session. Cloud scheduled tasks, formerly routines, run a saved Claude Code prompt automatically and are in research preview.